**Is `recording.stopped` the Zoom webhook event that tells me a recording is ready to process?**

It isn't. The event for that is `recording.completed`, which fires when the recording has been processed and is available. `recording.stopped` fires when a cloud recording is paused or stopped.

The webhooks reference of the partner-built Zoom plugin, in Anthropic's knowledge-work-plugins repository, lists eight recording events in all. Besides those two, `recording.started` marks a cloud recording beginning, `recording.paused` marks it pausing and `recording.resumed` marks it resuming. Three more cover removal and recovery: `recording.trashed` means the recording moved to trash, `recording.deleted` means it was permanently deleted, and `recording.recovered` means it was restored from trash.